Developing a Claude Code plugin doesn't require a marketplace, and the right tool depends on how long the plugin should stay loaded and where its files are. To have it load across sessions, scaffold it under `~/.claude/skills/`:

```bash
claude plugin init my-tool
```

For one session only, with a directory or `.zip` archive on disk, use `--plugin-dir`. For one session with a `.zip` archive hosted at a URL, use `--plugin-url`.